**Q: How do I swap the mock merchant for my own systems in the commerce-agents MCP server?**

Call `build_server` with your own backend and memory store, then run it over streamable HTTP:

```python
from merchant_mcp_server import build_server

server = build_server(backend=MyMerchantBackend(), memory_store=MyMemoryStore())
server.run(transport="streamable-http")
```

Here `MyMerchantBackend` and `MyMemoryStore` stand for your own classes. In anthropics/commerce-agents, the merchant-mcp-server exposes the merchant tools over a `MerchantBackend`, the layer that reaches your systems, and serves the retail example's mock merchant by default. `build_server` also accepts a `MerchantAgentConfig` and a `memory_write_filter`. A config you pass is used as given, so set `require_host_approval=False` in it, or every apply is held.